**I want thinking configured and a mandatory tool call in the same request. Which model and which thinking mode let me do that?**

Use adaptive thinking on a model that accepts forced tool use, the Claude API behavior you get from `tool_choice` type `tool` or `any`. Claude Opus 5 (`claude-opus-5`) is such a model. The exclusions are Claude Fable 5.2 and 5.1, Mythos 5.2 and 5.1, Opus 5.6 and 5.5, and Sonnet 5.6 and 5.5, which return a 400 error under any thinking setting. Other models accept forcing.

On the accepting models, the thinking mode decides the outcome. Adaptive thinking works together with a forced call. Manual extended thinking, set with `thinking: {type: "enabled"}`, returns an error. Note that Claude skips thinking on a forced call, so the response has no `thinking` block.